**Reference card: who produces each file in a hill-climb directory**

The `/claude-api hillclimb` workflow improves a Claude-powered app against a fixed eval by changing something, rerunning the eval and comparing scores. Each version of the app is a *variant* with its own folder: `baseline/` for the starting point, then `v1/`, `v2/` and onward. A *rep* is one repeated run of a case. The table sorts the files by where they come from.

| File | Origin | Content |
|---|---|---|
| `results.jsonl` | the eval run | one JSON object for each (case, rep) pair |
| `summary.json` | written per variant | the header for that variant |
| `traces/<id>_rep<k>.json` | the eval run | the complete transcript of one rep of one case |
| `change.md` | the analyzer | what the round changed, with the reasoning |
| `change.patch` | the applied edit | the diff that went into the codebase |
| `trajectory/scores.tsv` | the report builder, full or lite | per-case means of the primary metric, a column per round |

The first three rows appear in every variant folder. The two `change.*` files are the addition that round folders carry and `baseline/` lacks. `trajectory/scores.tsv` sits beside the variant folders and is derived output.

Traces are saved for all cases, train and test alike. The analyzer, which reads transcripts and proposes the next change, is given only the train ones.

These names are a contract, since the report generator walks this tree directly. The location of the tree is flexible: `.claude/hillclimb/<flow>/` is the default, and another path that fits the repository works too.